Every time an administrator at a translation agency opens claude.ai just to look at the company's AWS KMS key, a few access-denied entries land in AWS CloudTrail. The agency's cloud engineer counts four per visit and wonders whether the key policy is broken.

These entries are expected. With customer-managed encryption keys (CMEK) on Claude Platform and Claude Enterprise, Anthropic checks the key on three occasions: when someone verifies it, when someone attaches it to a workspace, and when someone views it on claude.ai. Each check adds four access-denied errors to CloudTrail.

Merely viewing the key on claude.ai is therefore enough to produce them, and the count of four matches one check. Verifying the key and then attaching it means two checks, each with its own four errors.